Scandit SDK is a plugin listed in the Claude marketplace on claude.com. The plugin supplies AI agent skills, and those skills are aimed at one job: integrating the Scandit Data Capture SDK. The plugin and the SDK have similar names but are different things. Scandit SDK is the name of the marketplace plugin, while the Scandit Data Capture SDK is the software development kit that the plugin's skills help an AI agent integrate.